While tidying up after a reorganization, Adaeze, an IT administrator at a publishing house, loops over a spreadsheet of Claude workspaces to register each one with the company's trace monitoring target. Most go through, but the workspace of a magazine that closed last year is refused.

Her loop uses the Claude API's beta endpoint Add a Telemetry Destination Workspace (`POST /v1/organizations/telemetry_destinations/{destination_id}/workspaces/{workspace_id}`), which puts one workspace on the list of a telemetry destination, the place that spans (trace records) are sent to. The magazine's workspace is archived, and an archived workspace that isn't on the list yet can't be added.

The restriction concerns new entries. Adding a workspace that is already on the list changes nothing and returns the existing entry. Adaeze filters her spreadsheet so that the loop skips archived workspaces which were never listed.